World Wide Technology's CEO has, since 2023, asked every executive to own a plan for growing AI in their part of the business, with about 50 leaders reviewing progress every Monday morning. Anthropic's case study on WWT's use of Claude says that requests for new tools consequently kept arriving faster than IT could build them. Sellers and sales operations usually knew which tools would make their work easier, but building them fell to an IT team whose list was already long.